The unified Claude experience brings Claude chat and Claude Cowork together as one Claude. Anthropic announced on October 23, 2026 that it was generally available for Claude Enterprise plans. Enterprise was not the first plan to get it: chat and Cowork had first come together for Pro and Max plans in September. Anthropic later noted that mentions of Max from before October 30, 2026 include what are now the Max and Ultra plans.